Kwame builds an operations dashboard that shows when his agents escalate to a stronger model and what each escalation costs. Some consultations come back with their text hidden, and he fears those rows will be empty.

They can still be filled in. In Claude Managed Agents (beta header `managed-agents-2026-04-01`), an advisor is a more capable model in the `multiagent` roster, and each consultation runs as its own session thread. When Anthropic's policy redacts the advisor model's output, everything structural stays visible: the thread, its status transitions, its timing and its usage. With the Python SDK, Kwame takes `session_thread_id` from a `session.thread_created` event whose `agent_name` is `anthropic.advisor` and retrieves the thread:

```python
thread = client.beta.sessions.threads.retrieve(
    thread_id, session_id=session.id, betas=["managed-agents-2026-04-01"]
)
print(thread.status, thread.usage.input_tokens,
      thread.usage.output_tokens, thread.usage.list_cost.amount)
```

The `list_cost` amount is an integer string in minor units of USD, so "131" is $1.31.